**A custom plugin reported as `third-party`**

An organization can find its own plugin listed with `plugin_name` equal to `third-party` in Get Plugin Usage. It can also see, in Get Skill Usage, a smaller `estimated_overage_spend` and an `attributed_list_price` that is reduced or `null`, along with a lower total for `distinct_skills_used_count` in List User Activity. These results share a cause: the names of some skills and plugins not made by Anthropic are unavailable to the Claude Enterprise Analytics API. The gap applies to Chat and Cowork unified chats that the November 20, 2026 session counting change has reached.